A migration on Marco's desk breaks into several independent parts, and doing them one after another would take the platform engineer far longer than he likes. He asks a colleague whether an assistant could work on the parts at the same time.

His colleague mentions Anthropic's Claude Code, Level 2 workshop, which includes a step called "Split the work." Participants take a project whose spec is already divided into pieces, run those pieces in parallel with subagents, and then bring them back together. Subagents are one of the Claude Code features covered in Level 1, so Marco is expected to be comfortable with them already, from that course or his own use. Level 2 applies them across a whole project of his own.